# Troubleshooting errors and streams in the Anthropic Ruby SDK

Several puzzling failures in Ruby code that calls Claude trace back to an installed version of the Anthropic Ruby SDK that predates the feature in use. Compare the installed version with the entries below.

**An `APIStatusError` has no `.type`.** That field was added in 1.26.0 (2026-03-31) to identify errors uniformly. Upgrade to 1.26.0 or later before relying on it.

**A message response has no `stop_details`.** Structured `stop_details` came one release later, in 1.27.0 (2026-04-01). In the beta types, version 2.25.0 (2026-12-22) made `stop_details` a union, so check its type before reading a refusal's fields.

**A `MessageStream` doesn't respond to `headers` or `status`.** Those two methods were added in 1.13.0 (2025-10-29). Response headers for streams and for errors had first been exposed in 1.10.0 (2025-09-29). The 1.13.0 release also made the core HTTP client handle thread interrupts.

**An error says that streaming is "required", but older logs say "recommended".** Version 1.4.0 (2025-08-05) changed the wording of the streaming error message from 'recommended' to 'required'. Alerts or tests that match the old word need updating.

**Streaming helpers are missing.** They arrived in 1.2.0 (2025-07-18). The beta stream implementation, along with a fine-grained tool streaming example, came in 1.3.0 (2025-07-28).

**The SDK doesn't support the project's Ruby.** Version 0.1.0-alpha.1 (2025-04-08) raised the minimum supported Ruby to 3.1 as a breaking change. The same release flattened the error hierarchy and added this iteration style on `Stream` objects, both also listed as breaking:

```ruby
for item in stream
  # handle item
end
```